**Checklist: catching omissions in list-style RAG answers**

When a reference answer is a list, a retrieval augmented generation (RAG) pipeline can get most items right and still fail. The recorded run of the Claude Cookbook guide "Retrieval augmented generation" (July 2, 2024) shows this. Asked about regional availability, the pipeline (Claude 3 Haiku generating) answered with Canada and Europe. The reference also included the United States, and the judge, Claude 3.5 Sonnet, returned `false` for the whole answer.

To review a list-style answer, count the critical items in the reference and find each one in the generated text. Three questions from the same evaluation set serve as practice.

**Enterprise capabilities, four items (Claude 3 era).**
- [ ] 200K token context window
- [ ] Tool use, for integrating with specialized applications
- [ ] Multimodal input
- [ ] Enterprise-grade security and data handling for sensitive information

**Prompt engineering tutorials, two items.**
- [ ] The tutorial on GitHub, which teaches concepts with examples
- [ ] The lighter-weight version in Google Sheets

**Content block delta types in Claude API streaming, two items.**
- [ ] Text deltas, with updates in the `text` field
- [ ] Input JSON deltas, with updates in the `partial_json` field

The pipeline's answers to these three questions covered every box, and Claude 3.5 Sonnet marked all three correct. The enterprise answer went further than its reference, adding details on security certifications, reliability features and global capabilities, and still passed because all four core points were there and the additions contradicted nothing.